A Claude Enterprise organization that wants its own AI security server, or one that its security vendor runs, to rule on prompts before inference begins can get this through inference hooks. Every prompt that the hooks govern goes to that server first. The server answers with one of two verdicts, allow or deny, and the hooks hold the start of inference until they receive it.